# Briefing: Financial and Disclosure Tools in the Speeda Connector

**What Speeda is.** Claude's marketplace lists Speeda as a connector, at claude.com/marketplace/plugins/speeda. Its purpose is to put Speeda's business intelligence about companies, industries and markets inside AI apps and tools. The headline categories are standardized company financials, industry reports, expert insights and startup data.

**Scope of this briefing.** Nine of the connector's tools relate to company numbers and to earnings or disclosure documents. They fall into two groups.

**Financial data (six tools).**
- `get_as_reported_financial_statements`
- `get_company_financial_indicators`
- `get_company_financial_reports`
- `get_business_segments`
- `get_daily_quotes`
- `get_element_value`

Going by their names, these tools cover statements as reported, financial indicators, financial reports, business segments, daily quotes and element values.

**Earnings and disclosure content (three tools).**
- `get_financial_results_briefing_long_summary`
- `get_flash_earnings_report_content`
- `get_integrated_report_long_summary`

Each name in this smaller group points to a type of document: a financial results briefing, a flash earnings report or an integrated report.

**Naming details.** All nine names begin with `get_`. Among the three earnings and disclosure tools, two end in `_long_summary`, namely those for the financial results briefing and the integrated report. The tool for the flash earnings report ends in `_content` instead.